**Which file each asset-comps phase produces**

Each of the three phases of a competitor analysis in the asset-comps skill (anthropics/life-sciences on GitHub) has its own file. The list of every competitor found in Phase 1 is stored as `enumeration.json`. Research results gathered in Phase 2 build up in `findings.json`. Phase 3 ends with the final Markdown document, `competitive_map.md`, laid out as `references/03-synthesis.md` specifies. A fourth file tracks the loop itself and is named `progress.json`. The skill calls all four its waypoint files.